**Q: I'm new to managing Claude Desktop. We use Bedrock, and my lead asked me to put us on the priority tier. Where does that go?**

The Bedrock service tier has its own managed setting, which Claude Desktop v1.5186.0 added on 2026-04-28. If you deploy through a plist or the registry, the MDM key is `inferenceBedrockServiceTier`. It is an enum, meaning that it accepts only a fixed set of values: `flex` or `priority`. If you use a local file or bootstrap remote configuration instead, the JSON path is `inference.serviceTier`:

```json
{
  "inference": {
    "serviceTier": "priority"
  }
}
```

The field sits directly under `inference`, not inside `inference.credential`, and the JSON name drops the word Bedrock.